Code that already marks customers as eligible for zero data retention (ZDR) on the Claude API needs only a changed value to unmark them. Instead of `{"type": "list", "eligibility_list_id": "elst_..."}` or `{"type": "policy"}`, the `efs_edc_20261119` key in `policy_attestations` gets `null`. Timing matters: the customer's requests must already have stopped going out with ZDR, and the customer shouldn't have Enterprise Frontier Safeguards through you. The call is the same user profile update, under the same `platform-efs-attestation-2026-11-05` beta.